**Who is responsible for what: your code and the SDK thread helper**

Using the SDK's thread helper with async tools divides the work between the helper and the application. The helper manages a message thread, the beta Messages API feature (header `message-threads-2026-08-12`) in which the server holds a Claude conversation for a short time. When a thread can't be continued, the remedy is a replay: the full conversation, sent in a new create request.

*Handled by the helper.* Its replay resends the async tool results in the conversation, both running results (sent while a call is still running) and late results (a call's output, sent in a later request). Each is resent in the form the application originally gave it.

*Left to the application: retrying failed calls.* A helper call may fail before any response starts, and an API error counts as such a failure. The messages handed to that call are then dropped by the helper. If they included a late result, Claude won't see it unless the application sends those messages again.

*Left to the application: rewriting a message.* Replay is more than a way to recover from a 404 `thread_not_found` error on a result. After a response that the application leaves out, the last `user` message it sent has to change, and no later request on the same thread is able to do that. The application edits its own copy of the conversation and replays it in a new thread.

*Left to the application: choosing a thread at all.* If async calls run so long that most late results would arrive after the thread has gone, each costing a 404 and a replay, send the conversation without `thread`.